**Saved groundwork, not saved answers**

Marcus supports a recipe website and has considered storing Claude's replies in his own database to save time. The trouble is that users ask different questions about the same long cookbook text, so an old reply rarely fits.

What stays the same is the input, and the Claude API's prompt caching targets exactly that. Claude handles a request in four steps: tokenizing the prompt into smaller pieces, creating embeddings for each token, adding context based on surrounding text, and generating the output text. The first three are preprocessing on the input message, and they are the work that prompt caching saves. The final step, generating the output, is distinct from them.

When Marcus sends the same cookbook text again, Claude reuses the saved preprocessing and then generates the output for the new question. This helps only when the same content is sent repeatedly.